Source attribution tiering, in the use-case-triage skill of Anthropic's ai-governance-legal plugin (claude-for-legal repository), sorts model-knowledge citations, those not drawn from a registry, research tool, web search or the user, into three tiers: `[settled]`, `[verify]` and `[verify-pinpoint]`. The skill instructs Claude never to strip or collapse the tags. Its stated reason is that the tiering surfaces the real verification work, since "a reader who verifies everything verifies nothing."